**Q: I added a deny rule for `Bash(git push *)` in Claude Code on Windows, and now Claude has stopped using PowerShell. No message, nothing. Bug?**

It's deliberate. On Windows with Git Bash installed, denying Bash in a settings file or with `--disallowedTools` also turns off the PowerShell tool for the session. A `Bash` rule doesn't restrict the PowerShell tool, which has its own permission rules, so leaving it on could let Claude run what you denied.

A scoped rule such as `Bash(git push *)` turns off only PowerShell, without a warning. A rule removing the whole Bash tool, such as a bare `Bash`, turns off both shell tools, leaving Claude none for the session.

Setting `CLAUDE_CODE_USE_POWERSHELL_TOOL=1` or adding a scoped `PowerShell` rule to a settings file keeps PowerShell on.